**What ID formats do the filters on the chat projects analytics endpoint expect? I only have a plain UUID for my group.**

A bare group UUID works for the group filter. On the Claude API's Get Chat Project Usage endpoint (`GET /v1/organizations/analytics/apps/chat/projects`, Claude Enterprise plan, `read:analytics` scope), the `filter[]` dimensions take these values:

- `project_id`: a tagged project id, `claude_proj_...`
- `user_id`: a tagged user id, `user_...`
- `rbac_group_id`: the tagged id `rbac_group_...`, as emitted in responses and by the spend-limits API, or a bare group UUID

The `rbac_group_id` filter uses time-of-usage attribution. It matches users who held the group at any point during each covered UTC day, so membership on the day in question is what counts.